**Letting users follow tool activity as it happens**

People waiting on an agent that reads files and runs searches usually want a sentence about each step, such as which file Claude is opening and why. On the Claude API, Claude Opus 5.5, Claude Mythos 5.2 and the other supported models write such short notes ahead of tool calls, and an application can show them while the model's reasoning stays concealed. Claude may skip the note before any given call. The feature that provides this is progress updates, currently in beta; requesting `display: "updates"` needs the `thinking-display-updates-2026-08-18` beta.